# Pairing session: a streamed book list that would not deserialize

Two developers were wiring Claude structured outputs (JSON replies that follow a schema) into a Java program that streams its responses through the Claude Java SDK.

**Priya:** I try to parse each stream event as it arrives, and it breaks. Is streaming unsupported?

**Tomas:** It is supported, but you have to gather the whole response before deserializing the JSON. Collect the JSON strings from the stream with `MessageAccumulator`. When everything has accumulated, call `MessageAccumulator.message(Class<T>)`. That converts the accumulated `Message` into a `StructuredMessage`, which deserializes the JSON into your class automatically.

**Priya:** Which class? I only have a local variable of type `List<Book>`.

**Tomas:** No valid schema can come from that. Type erasure removes generic information outside fields. Fields keep it in the class's metadata, so define a holder:

```java
static class Book {
    public String title;
}

static class BookList {
    public List<Book> books;
}
```

The SDK can derive a schema from the `books` field, and `BookList.class` is what you pass.

**Priya:** If conversion fails, I planned to write the error straight to our logs.

**Tomas:** Look at what it contains first. When the SDK cannot convert a JSON response to a Java instance, the error message includes that JSON response, which helps with diagnosis. Should the response possibly hold sensitive information, either avoid logging it directly or redact the sensitive details from the message.